Browsing the company's shared Prometheus, which the whole engineering department can read, Dmitri notices colleagues' email addresses among the labels scraped from the hosts that run Claude Code cloud sessions. Some runners have no such line at all.

The series is `claude_code_self_hosted_runner_locked_account{email}`, served by the Claude Code self-hosted runner, the process that executes cloud sessions in a self-hosted environment (public beta on Team and Enterprise plans). It appears once two things have happened: the runner has locked to a user, and a session token carrying an `act.email` claim has been issued. A runner locked to a Claude Tag agent never shows it, because those session tokens carry no `act.email`.

The label's value is the account email. Where a metrics store is broadly readable, as Dmitri's is, drop or hash that label at scrape time, for example with Prometheus `metric_relabel_configs`.